Which model can run code in a sandbox on the Claude API? Among Haiku models, `claude-haiku-4-5-20251001` and `claude-haiku-5-5` can. The Sonnet choices are `claude-sonnet-4-6`, `claude-sonnet-5`, `claude-sonnet-5-5` and `claude-sonnet-5-6`. Opus offers `claude-opus-4-5-20251101`, `claude-opus-4-6`, `claude-opus-4-7`, `claude-opus-4-8`, `claude-opus-5`, `claude-opus-5-5` and `claude-opus-5-6`. For Mythos there are `claude-mythos-preview`, `claude-mythos-5`, `claude-mythos-5-1` and `claude-mythos-5-2`, and for Fable `claude-fable-5`, `claude-fable-5-1` and `claude-fable-5-2`. Each of these is a supported model for the code execution tool.